If shell commands are blocked in a Claude Code cloud session whose repository ships its own plugins, one possible cause is a hook that reaches beyond its plugin's folder through a `../` path. Such hooks fail in the cloud. The situation became possible on December 3, 2026, when version 2.1.335 let cloud sessions load the plugins and mods kept in the repository under `.claude/skills`.